If a change to the Anthropic SDK for Java fills in a default on a request the caller built, drops part of it, reorders it or validates it, a reviewer reports that code as Important. A check written on the client side that duplicates validation the API performs gets the same treatment. Both rules appear in the list of Important findings in REVIEW.md of the anthropics/anthropic-sdk-java repository.